A value of 0 does not mean "fetch nothing" when the Anthropic Terraform provider lists memory stores: it fetches all items, just as omitting the setting does. To cap how many stores are fetched, give a number as the upper limit. The setting in question is `max_items`, a Number argument on the `anthropic_beta_memory_stores` data source.

```hcl
data "anthropic_beta_memory_stores" "uncapped" {
  max_items = 0
}
```